"C&D Received — Triage" is the title of the memo template that the cease-desist skill in Anthropic's claude-for-legal ip-legal plugin uses for an incoming cease-and-desist (C&D) letter. Its parts cover the assertion, rights validity, legal basis cited, plausibility assessment, our exposure, options, deadlines and immediate actions. The options run A to F: comply quickly, negotiate, respond firmly, ignore and preserve, pre-empt with a DJ action, and file to cancel or invalidate. The recommendation picks one, gives two sentences of rationale and carries the tag `[SME VERIFY: counsel to confirm before executing]`.